**Arranging coverage in Slack before you leave**

While you are away, colleagues still need answers about your work, and scheduled posts keep arriving with nobody reading them. Both problems are handled by a short routine before departure: post one message describing the state of things, pin it, tell Claude to answer from it, and have Claude pause the standing (scheduled) work in the channel. This is the pinned handoff message pattern in Claude Tag, Claude's Slack presence, and it runs in the personal channel you keep with Claude.